**The repository name in a Claude Tag bug-fix prompt**

The repository name in a Claude Tag bug-fix prompt tells Claude which code the Slack request concerns, and including it means the repository is cloned before work starts. It can go at the front of the message, as the phrase "in acme/data-pipeline" does in this example:

```text
@Claude in acme/data-pipeline, reproduce the bug in this thread, fix it, and open a draft PR. Done means CI is green and the PR links back here.
```

Swap the example name for the repository where your bug lives.